Letting Claude judge whether a request needs thinking, and how much of it, is called adaptive thinking, and the Claude Messages API selects it with `"type": "adaptive"` in the `thinking` field of `messages/create`.

```json
{
  "thinking": {"type": "adaptive"}
}
```

Nothing else in the object is required, though `display` and the beta field `block_binding` (beta `thinking-binding-controls-2026-08-01`) may be added. Three other types exist: `"disabled"`, `"between_tools"` and the deprecated `"enabled"`. Claude Opus 4.5 and Claude Haiku 4.5 reject `"adaptive"` with a 400 error.